# Review checklist: a `web_fetch` block list in `anthropic_beta_agent`

This checklist is for reviewing a Terraform change that configures the `web_fetch` tool of a Managed Agents agent. It applies to the `anthropic_beta_agent` resource of the Anthropic Terraform provider, which is in public beta and may introduce breaking changes. The entry under review sits in `tools.agent_toolset_20260401.configs`, the list of per-tool overrides.

```terraform
configs = [{
  web_fetch = {
    enabled         = true
    blocked_domains = ["ads.example.com"]
  }
}]
```

1. **Are the attribute names valid?** The `web_fetch` entry accepts six attributes, all optional: `allowed_domains`, `blocked_domains`, `enabled`, `max_content_tokens`, `permission_policy` and `url_sources`.

2. **Is the override of the toolset default intended?** The Boolean `enabled` states whether the tool is enabled and available to Claude. It takes precedence over the setting in `default_config`, the configuration applied to all tools in the set. Here `enabled = true` makes `web_fetch` available whatever the default says. The attribute works the same way on `glob`, `grep` and `read`.

3. **Is each blocked entry a plain hostname?** Values look like "ads.example.com" and carry no scheme, port or path.

4. **Is the reach of the block understood?** The tool never fetches a URL whose host is a listed domain, and subdomains of a listed domain are blocked too.

5. **Is the list length acceptable?** `blocked_domains` holds at most 64 entries. It also cannot be empty: an empty list is rejected, so a change that removes the last domain should remove the field.

6. **Is `allowed_domains` absent?** A block list cannot be combined with an allow list, so the entry may carry only one of the two.